A security reviewer has been handed a colleague's request to try out an open-source coding agent demo, and her checklist has three lines: what permissions does it get, where does the API key live, and which network does it join? The infrastructure README of anthropics/riv2025-long-horizon-coding-agent-demo, Anthropic's archived AWS re:Invent 2025 demo, covers each one for its AWS CDK stack.

Permissions come from two IAM roles, a task execution role and a task role, which the README describes as least privilege. The Anthropic API key is stored in AWS Secrets Manager. For networking, the stack uses the account's existing default VPC together with security groups.

Her review is still needed. The repository receives no security patches, and its main README asks anyone adapting the code to check the IAM policies against their own threat model before deploying near real workloads or data.